**Five principles of technical writing in the Engineering plugin**

The `documentation` skill in Anthropic's Engineering plugin, published in the repository anthropics/knowledge-work-plugins, closes with five principles. In order, they are: write for the reader; start with the most useful information; show, don't tell; keep it current; and link, don't duplicate. The last three concern evidence, upkeep and repetition, and an architecture doc illustrates them well.

An architecture doc, as the skill defines it, covers four things. It sets out context and goals, presents a high-level design with diagrams, records key decisions and trade-offs, and describes data flow and integration points.

"Show, don't tell" asks the writer to use concrete material, and the skill names three kinds: code examples, commands and screenshots. A passage on an integration point could therefore include a code example instead of relying on description alone.

"Keep it current" comes with a reason. The skill holds that outdated docs are worse than no docs. On that view, an architecture doc whose data flow description no longer matches the system is worse than having no such document, and the skill's remit accordingly covers maintaining documentation as well as writing it.

"Link, don't duplicate" directs the writer to reference other docs instead of copying them. When an architecture doc reaches an integration point whose endpoints are already described in API documentation, the principle favors a link to that documentation over a second copy of the endpoint details.